An organization whose users never saw a warning can still be subject to the Claude Desktop security change for older HTTPS and SSH servers. That is the situation in Claude Desktop on third-party (3P) with the Enterprise Admin Console: the change takes effect there even though no notice is shown to users. The procedure for checking servers is written for 3P and for Claude for Government, and it belongs to the notice worded "Claude may stop connecting to some older servers".